A materiality threshold and a named audience are two elements of a good Claude Cowork variance prompt. The threshold, such as "10% or $50K", is the line that decides which movements count, so the narrative covers what matters and skips the rest. The audience, such as leadership, tells Claude who is reading. For leadership, the same numbers are written up with less line-level detail and more interpretation than an audit version would carry.